Certain server-managed settings in Claude Code, hooks being one example, need approval. Whether you approved them yourself or Claude Code applied them without asking, Claude Code records a hash of those settings for each organization or gateway. This record doesn't age out with `cleanupPeriodDays` and remains until you remove it. Its location is `remote-settings-consent.json` inside `~/.claude/`.